A first-year graduate student has just received her lab's first batch of sequencing results from individual cells, and her advisor asks how she will decide which cells are good enough to keep. She wants a written set of rules to start from.

One is published in Anthropic's knowledge-work-plugins repository on GitHub. The bio-research plugin there, which is used with Cowork or installed directly in Claude Code, contains a skill named single-cell-rna-qc. That skill includes a reference document at `bio-research/skills/single-cell-rna-qc/references/scverse_qc_guidelines.md`. It sets out quality control (QC) best practices for single-cell RNA-seq data, following the recommendations of the scverse ecosystem. The student will find descriptions of five per-cell metrics (count depth, gene detection, and mitochondrial, ribosomal and hemoglobin content), the reasoning behind filtering with the Median Absolute Deviation, recommended thresholds, and guidance on reading histograms, violin plots and scatter plots.